**Q: I've been building against a local SingleStore for a while and we're finally ready to go live. Does the SingleStore plugin for Claude Code have anything for that step?**

It does: the `singlestore-cloud-deploy` skill. A skill is a bundle of guidance meant for a particular kind of request, and this one is meant for when a user wants to deploy SingleStore to the cloud, go to production, use SingleStore Helios, host a managed SingleStore service, create a Helios cluster, or migrate from a local SingleStore. Your situation matches two of those cases directly, going to production and migrating from a local setup. It is one of three skills in the official plugin that SingleStore makes.